Two volunteers at a food bank set up the same chat tool on different machines. Ravi's run ends in `FileNotFoundError`, while Elke's reports `Connection closed`. Both begin rereading `client.py` for typos.

These messages from the Python client in the Model Context Protocol (MCP) "Build an MCP client" tutorial (Python MCP SDK 2.4.0 or higher) point at the server command instead. Both volunteers launched something like this:

```bash
uv run client.py node /path/to/build/index.js
```

For `FileNotFoundError`, Ravi should ensure that the command that starts the server is available on his machine: `node` here, or `uv` for a Python server. For `Connection closed`, Elke should check her server path and run the server command directly to see whether it starts:

```bash
node /path/to/build/index.js
```